A monitoring or tool-serving process sometimes attaches to a Claude Managed Agents session that another service started, without having seen the create request. Because async tools (the agent continuing while calls run) change how a client must answer calls, the process should find out which mode applies. The session response holds the answer in its `async_tools` field, present everywhere except on a self-hosted Claude Managed Agents server.